To spot records that change after the fact, a used-bookstore marketplace keeps a side database of checksums and a query for repeated identifiers. `axt-verify`, Anthropic's open-source verifier for the Access Transparency transparency log (beta), already makes both checks and exits with status `1` on a hit. During `run`, it compares events inside its window, by default starting 7 days before the newest event previously read, with what earlier runs recorded. An event fails if its leaf bytes (its logged form) differ, its index moved, or it lost an index it once had. Within one run or one `events FILE` input, it also fails an activity `id` found at two different indices, or found twice at the same index with differing content. Older history falls outside the window, so kept exports are still needed to catch changes there.